**`usage` and `stats` on a session returned by Archive Session**

`usage` is the object on a Managed Agents session that reports consumption. In the example response of the Claude API's beta Archive Session endpoint, it contains `active_seconds`, `input_tokens`, `output_tokens`, `cache_read_input_tokens`, `cache_creation`, `list_cost` and `server_tool_use`. A separate `stats` object holds `active_seconds` and `duration_seconds`. The nested parts of `usage` look like this:

```json
"cache_creation": {
  "ephemeral_1h_input_tokens": 0,
  "ephemeral_5m_input_tokens": 0
},
"list_cost": { "amount": "2500", "currency": "USD" },
"server_tool_use": {
  "web_fetch_requests": 0,
  "web_search_requests": 3
}
```